A marketing analyst at an online furniture shop keeps years of order data in a cloud database, and she is tired of waiting for an engineer every time she has a question about it. She would rather ask in plain language and look around the data herself. Her company's data is in ClickHouse Cloud, so the ClickHouse connector listed in the Claude marketplace fits her case. It connects Claude to her ClickHouse Cloud databases and lets her query and explore that data through natural conversation. She finds the listing in the marketplace, chooses "Add to Claude", and then asks her questions in ordinary sentences. From the same conversation she can browse databases and table schemas and have read-only SQL queries run against her data.